**We're well under every workflow limit I know of (threads, lifetime, open runs), yet the agent's workflow never started. How is that possible?**

The published numbers aren't the whole set. The Claude Managed Agents (beta) server also limits dynamic workflows in other ways, so staying within the thread, lifetime and open-run limits doesn't guarantee that a workflow is accepted. When the server refuses a workflow at the start, it sends a `workflow_run.error` event and creates no run. Have your client watch for that event on its own instead of waiting for a run to end, because there is no run.

Timing changes the outcome. If a run has already started and then goes over one of those other limits, it ends with `result.error.type: "unknown_error"`, following a `workflow_run.error`.